Wen writes user guides that live in a `docs` folder next to the application's code folder. He starts Claude Code in the code folder, and whenever Claude needs a guide he copies it in and later deletes the copy.

The Claude Code setting `permissions.additionalDirectories` removes the copying. It gives Claude file access to directories outside the one where the session started, treating them as additional working directories. The value is an array of directory paths, and it is unset by default. For Wen's layout, settings.json needs only this:

```json
{
  "permissions": {
    "additionalDirectories": ["../docs/"]
  }
}
```

The access is for files. Most `.claude/` configuration is not discovered from these directories, so if the `docs` folder has its own `.claude/` folder, Wen shouldn't count on Claude Code picking up what is in it.